# Recipe: an order-status tool for Claude Managed Agents in Python

**Goal.** Let an agent on `claude-opus-5-6` look up orders with a function in your own code, using Claude Managed Agents (beta). A *custom tool* is a tool that you declare on the agent and run in your client.

**1. Declare the tool.** It goes in the `tools` list of `client.beta.agents.create(...)`, with its arguments described by JSON Schema under `input_schema`.

```python
agent = client.beta.agents.create(
    name="order-agent",
    model="claude-opus-5-6",
    system="You answer questions about order status.",
    tools=[{
        "type": "custom",
        "name": "get_order_status",
        "description": "Look up the status of an order.",
        "input_schema": {
            "type": "object",
            "properties": {"order_id": {"type": "string"}},
            "required": ["order_id"],
        },
    }],
)
```

**2. Drive the session.** With a `session` already created from this agent and an environment, open the stream, send the question, and react to each event type.

```python
def get_order_status(order_id: str) -> str:
    return f"{order_id}: shipped"

with client.beta.sessions.events.stream(session.id) as stream:
    client.beta.sessions.events.send(
        session.id,
        events=[{"type": "user.message",
                 "content": [{"type": "text", "text": "Where is order A17?"}]}],
    )
    for event in stream:
        match event.type:
            case "agent.message":
                print("".join(b.text for b in event.content if b.type == "text"))
            case "agent.custom_tool_use":
                result = get_order_status(**event.input)
                client.beta.sessions.events.send(
                    session.id,
                    events=[{"type": "user.custom_tool_result",
                             "custom_tool_use_id": event.id,
                             "content": [{"type": "text", "text": result}]}],
                )
            case "session.status_idle":
                if event.stop_reason and event.stop_reason.type == "end_turn":
                    break
```

**Notes.** The property name `order_id` matches the function's parameter, which lets `**event.input` unpack directly into the call. The reply quotes `event.id` as `custom_tool_use_id` and wraps the result in a text block. The idle branch checks that `event.stop_reason` is present before reading its `type`, and it exits only on `end_turn`.